**Getting a credential for scripted Claude Desktop configuration**

A script or pipeline that reads or replaces the Claude Desktop configuration needs a key, and the person who creates it is the Primary Owner. After signing in at claude.ai, they first switch into the organization that holds the Claude Desktop deployment. They then name the new key, choose its scopes, and copy it at once, since there is no way to see it a second time. This Admin API key comes from **Organization settings > API**, through the **Create key** button.